AngelList MCP, the Model Context Protocol product behind the AngelList plugin in the Claude marketplace, requires a fund manager to authenticate once. After that single authentication, the manager can query capital accounts, distributions and documents by prompt. According to AngelList's listing, those queries reach across every vehicle of the fund.